Lukas has sent patches to many open source projects, so he is puzzled when he cannot submit his edit to the Model Context Protocol (MCP) specification for review the usual way. The explanation is a rule of the project: only members of the `modelcontextprotocol` GitHub organization can open pull requests on the specification repository (github.com/modelcontextprotocol/modelcontextprotocol). Membership comes from being active on issues or in the working groups and interest groups that organize protocol work. The Member role on the MCP contributor ladder lists the requirements and says who sponsors a new member, so that is what Lukas reads to learn what is expected. Once he is a member, he submits changes by following the repository's CONTRIBUTING.md. Until then he can raise his change in an issue or a working group's channel, where a member or maintainer can pick it up.